Priya maintains a contract-review tool and wants to know how large a prompt is before she sends it. Until now she has divided the character count by a rough constant, which ignores the system prompt and the tool definitions entirely.

The Claude API's Token Count endpoint replaces that guesswork, because it counts the tokens in a Message without creating the Message. She sends her request to `POST /v1/messages/count_tokens` and gets back a `MessageTokensCount` object with a single field, `input_tokens`. That number is the total across the messages, the system prompt and the tools she supplied, so she has nothing to add up afterward. A successful call (HTTP 200) returns a body of this form:

```json
{
  "input_tokens": 2095
}
```

Her code reads `input_tokens` and drops the character-based estimate.